**Sizing a Claude Haiku 4.5 request: `max_tokens` is 8000 and I'd like 10000 tokens of reasoning. Valid combo?**

Not without interleaved thinking. Manual extended thinking, the legacy mechanism that Claude Haiku 4.5 supports, requires `budget_tokens` to be smaller than `max_tokens` so the response has room. Interleaved thinking is the one exception to that rule. Raise `max_tokens` above the budget:

```json
{
  "model": "claude-haiku-4-5-20251001",
  "max_tokens": 16000,
  "thinking": {"type": "enabled", "budget_tokens": 10000},
  "messages": [{"role": "user", "content": "Find the flaw in this shift schedule."}]
}
```

Read the 10000 as a target for how many tokens Claude spends thinking. It isn't a strict cap. The number also refers to the full thinking, so comparing it with the length of the summary that the Claude API returns measures the wrong thing. Claude 4.7 and later models reject this `enabled` form with a 400 error.